Five quality levels are available when rendering video in the Zoom Video SDK for Web. Value 0 is a thumbnail (`Video_90P`), 1 is low quality (`Video_180P`), 2 is standard (`Video_360P`), 3 is HD (`Video_720P`), and 4 is Full HD (`Video_1080P`), which needs webrtc mode. As the Zoom plugin's video-rendering guide shows, these values are members of the `VideoQuality` enum, imported from `@zoom/videosdk` and passed to `attachVideo()`.

```javascript
import ZoomVideo, { VideoQuality } from '@zoom/videosdk';

const element = await stream.attachVideo(userId, VideoQuality.Video_360P);
```